A directly called server tool that was left unfinished beside a client tool call gets run by the Claude API on your next request. That request must carry a user message containing only the client `tool_result` blocks, and it must keep the same `tools` array. The response that follows starts with the server tool's result block. Text after the results ends the turn early, and for a server tool that Claude called directly, the request fails with a 400 error naming the unresolved server tool.